# Reference card: the first six Claude Platform cost levers and their conditions

Each early lever cuts spend without a measured quality loss, but the size of each figure is tied to the setting in which Anthropic measured it.

| Lever | Measured saving | Condition |
| --- | --- | --- |
| Prompt caching (reusing repeated context) | Factor of 4.8 to 7.2; 83% to 86% | Research agent; small triage agent |
| 1-hour cache duration | 5-minute default cost 54% more | 1 turn in 10 came after a pause |
| Input trimming | A further 21% to 26% | Small triage agent |
| Tool search (deferring tool definitions) | 45%; 20% | 500 definitions attached; GitHub MCP server's toolset deferred |
| Data files through code execution | 92% | 25-question data task, prompt caching off |
| Batch API | 50% | Results arrive within 24 hours |

**Where the saving shrinks.** The longer cache duration stops paying when pauses are rare: at 1 turn in 20, the 5-minute and 1-hour durations cost about the same. Tool search is free of quality cost for tools that the task never needs.

**What happens to latency.** Prompt caching and code execution on data files both ran faster. Input trimming and tool search were neutral. On earlier models, the 1-hour cache stayed warm after a pause. The Batch API gives up immediacy, so it belongs on work that can wait.

**What happens to quality.** Caching, the 1-hour duration and batching cost nothing in quality. Code execution improved it, answering 25 of 25 questions correctly instead of 7.

**Where to begin.** Prompt caching is the first lever to try on any workload and any model, and it was usually the largest one in Anthropic's measurements.